**Can we promote the Helm-deployed MCP tunnel for Claude Enterprise straight to production, or is there review work left for us?**

Plan on review work. An MCP tunnel connects claude.ai to your MCP servers through a tunnel stack (the tunnel client and the proxy) that you run, and the steps for deploying its chart give you a reference deployment. Fitting that deployment to your organization's security requirements is your responsibility.

Some of the places where your choices matter are visible in the setup itself. The proxy doesn't authenticate its caller, and the chart's NetworkPolicy blocks ingress to the pods only if your cluster's network plugin enforces it. An `allowed_ips` list under `upstream` in `values.yaml` limits the addresses that the proxy can reach. You also choose who creates the certificates, which decides whether the CA key is in the deployment.